Teams that repurpose content regularly can make every round quicker and closer to their brand by keeping the reference material in one standing place. Brand guidelines, earlier examples and best practices for each platform go in as stored knowledge, alongside instructions about holding the brand voice (casual but expert, for instance). In Claude.ai, the feature for this is a Project: the materials belong in Project Knowledge, the voice guidance in project instructions, and "Content Production" is one possible name.